The `cp` command below is an example of the easiest way to fill the data directory of the freeform breakout in Anthropic's Agent SDK workshop. It copies the files from the data directory of the `customer-support` breakout:

```bash
cp ../customer-support/data/* .
```

The general method is to copy from whichever other breakout is close to the participant's use case, and then edit the JSON so that it matches the participant's scenario.